Would a higher role help when claude.ai's Security posture page turns down an attestation on account of its comment? It would not. Upgrading the member from **Can manage** to **Owner access**, or making the member an Owner, leaves the outcome unchanged, because the member's role plays no part in the decision. This behavior is called a refused save, and it applies to Owners just as it does to everyone else who attests.